Three new hires join a company in the second week of its billing month, yet the monthly Claude API credit already delivered to its Claude Console organization doesn't grow. Each credit is based on the seats on the plan at the start of that billing month, so the increase, $60 USD for three Standard seats, appears in the following one. The total can never pass $500 USD. This is how adding seats works for the pooled API credit on a Claude Team plan.